To turn a calendar and Common Room data into a weekly briefing, Claude is directed to a particular skill and given four steps under it: retrieve external meetings, ask the user for them if no calendar connector exists, research each meeting, and compile the result. The skill is called weekly-prep-brief. Claude is pointed to it by the weekly-brief command in the partner-built Common Room plugin, found in Anthropic's knowledge-work-plugins repository on GitHub.